**How to use another Claude Code mod's noun**

Claude Code ships with seven mods, plugins that hook the engine's events as functions `($, e, next)`. Their code is published in the `mods/` folder of the anthropics/claude-code repository. A mod may add a noun (a member of `$`) and describe its types in a contract file, `types/index.d.ts`. The `telemetry` mod, for instance, declares `$.telemetry` in `telemetry/types/index.d.ts`, which exports types including `Telemetry`, `TelemetryLogEntry` and `TelemetryMarkEntry`. How you reach a contract depends on where your code lives.

**From another mod in `mods/`**

1. Call the noun directly. `mods/tsconfig.json` includes `*/types/**/*.d.ts`, so each mod's contract is already in view. A call to `$.telemetry.log(…)` written in the `diff` mod is typed against `telemetry`'s contract as it stands.
2. Do not copy the contract. The calling mod reads the same file as the owner.
3. If a helper has to name one of the types, such as `TelemetryLogEntry`, import it by path from the owning mod's types folder.

**From a plugin outside the repository**

1. List the mod under `dependencies` in your plugin's `plugin.json`.
2. Look in your plugin's `.claude-plugin/types`, where the engine lays the mod's contract beside `claude-code/`.

Searching the repository's marketplace for these mods will find nothing, because they are not listed there. The mods README says that the copies that matter are the ones already in your Claude Code.